**What does Anthropic suggest for getting the actual content of Cowork and Claude Code sessions? I see more than one option.**

Anthropic recommends the Compliance API, whose session endpoints are available to Claude Enterprise organizations. It is a pull model: you query and export over HTTPS with your existing Compliance Access Key, on Anthropic-hosted infrastructure. The alternatives are based on OpenTelemetry and exist for two products, as Cowork's OpenTelemetry logging and Claude Code monitoring. These push data to an OTLP collector that you run along with its storage, after an admin configures an endpoint and content-capture settings. They give tool inputs as truncated summaries, while the Compliance API returns up to 10,000 bytes for each input by default and about 1 MiB on request.